**Q: I assumed that any file with an ID in the Claude Files API could be fetched back. Is there a case where the API refuses the download?**

Yes, having the ID is no guarantee. The Download File endpoint of the Claude API's beta Files API, `GET /v1/files/{file_id}/content`, can respond with the error code `file_not_downloadable`. It arrives with HTTP status 400, and you find the code in the response body at `error.details.error_code`.

Check that field instead of treating every 400 the same way, because four other codes on this endpoint also use status 400. An expired file has its own code, `file_expired`, which is returned with HTTP status 404.